**Q: New here. Are imported chats read-only, and if I can reply, does my message go back to claude.ai?**

They aren't read-only, and claude.ai isn't the one answering. In Claude Desktop on third-party (3P), you can open any imported conversation from the sidebar and keep chatting in it. The reply comes from your configured inference provider, meaning the provider your organization set up to serve the model for the app. That lets you take work you began on claude.ai and carry it on with your organization's own provider. For a conversation imported from claude.ai, expect a **Resume imported session?** prompt on your first message, and click **Trust and resume** to go on.